`project_tag_key_id` is the path parameter of the List Project Tag Values endpoint in the Claude Admin API. It is a string that holds the ID of the tag key whose values are to be listed, and tag key IDs are prefixed `tkey_`. The ID sits between `project_tag_keys` and `values` in the URL:

```
GET /v1/organizations/apps/project_tag_keys/{project_tag_key_id}/values
```

This endpoint is in beta for eligible Claude Enterprise organizations, as part of the Admin API for project tags.